**Checking a fundraising goal before committing to it**

A development director who is weighing a $2M capital campaign may want to see what that number requires before agreeing to the campaign or committing to a feasibility study. Typing the goal into the Claude app answers this need. Claude responds in the conversation with an interactive chart of donation tiers that begins with the lead gift at the top and works downward. This visual is the gift pyramid, and Claude draws it inline.